`cache_control`, `strict`, `defer_loading`, `allowed_callers`, `input_examples` and `eager_input_streaming` are the six optional properties that a tool definition can carry in a Claude API request. In that order, they set a prompt-cache breakpoint, make tool names and inputs follow the definitions, postpone loading until tool search finds the tool, restrict who may call it, supply sample inputs, and pick the input streaming mode. Support is not uniform across the `tools` array. For example, `eager_input_streaming` is limited to user-defined tools, `input_examples` is unavailable on server tools, and the wait tool takes `cache_control` alone.